Labeling a chat message as AI-generated does not make it welcome where Model Context Protocol (MCP) contributors talk to each other. The project values that space for productive discussion between humans, so it tolerates no AI-generated messages there, and a poster can face a ban, even a permanent one, from the `modelcontextprotocol` organization and its community spaces. The space in question is the MCP contributor Discord server, and the rule is part of the AI Contribution Policy.